Measuring how a brand shows up, identifying key content opportunities, and publishing content that closes those gaps are three tasks that together go under the heading "Build an AI content program." A marketing team can carry them out, AirOps says, with its product listed in the Claude Marketplace and powered by Claude, the AirOps AI Marketing Platform.